An organization's existing SaaS checklist, covering controls such as single sign-on, role-based access, data handling terms and audit logs, is a model for vetting AI providers too. Anthropic gives that advice in "The enterprise guide to securing coding agents" and points to its own product as an example. Code and prompts aren't used to train generative models under Anthropic's commercial terms unless the customer chooses to share them. The Anthropic Trust Center holds an ISO 27001 certificate and a SOC 2 Type 2 report. Single sign-on and role-based access control (Enterprise) are available for Claude Code.